After a Claude Code cloud session restarts, the tool lists of your connectors can be reused, while every other MCP server goes uncached and connects at startup. Claude Code 2.1.285, released September 29, 2026, introduced this behavior for a value placed in the cloud environment's variables, not in a settings file. That value is `MCP_DISCOVERY_CACHE=1`.